**Content policy enforcement with Claude (Claude Cookbook guide)**

"Content policy enforcement with Claude" is a Claude Cookbook guide published August 13, 2026. It builds a content moderation pipeline in Python with three parts. Claude first compiles a written, plain-English policy into deterministic JSON rules. Claude then extracts typed fields from each piece of content, including creative images. Finally, a rule engine applies the rules to those fields and issues the verdict, without ever calling a model. The guide's companies, brands, policies and images are synthetic, and its rules shouldn't be used as compliance guidance.